**Annotated response: a Messages API reply with thinking, piece by piece**

The request goes to `claude-opus-5-6` with `thinking={"type": "adaptive"}`. That setting is adaptive thinking, which fits the amount of reasoning to the request: little or none for a one-fact question, a great deal for a tricky bug. The prompt asks whether a store should apply a 25% discount or a $15 coupon first on a $120 jacket with 8% tax. The content of the reply looks like this:

```json
{
  "content": [
    {
      "type": "thinking",
      "thinking": "",
      "signature": "EosnCkYICxIMMb3LzNrMu..."
    },
    {
      "type": "text",
      "text": "**Apply the 25% discount first, then the $15 coupon.** You'll pay **$81.00**. ..."
    }
  ]
}
```

**First block, `type: "thinking"`.** The comparison of the two orders belongs here. Discount first leaves $75.00, and coupon first leaves $78.75. The text is hidden by default, which explains the empty string.

**`signature`.** This string is an encrypted copy of everything Claude thought. It arrives whether or not `thinking` has text, and it lets Claude resume from that reasoning in a later turn.

**Second block, `type: "text"`.** Only the conclusion appears here: discount first, $81.00 to pay.

**What the order means for your code.** The answer sits second in this reply, so the first item of `response.content` is an unreliable place to look. In Python, filter by type:

```python
for block in response.content:
    if block.type == "text":
        print(block.text)
```

Requests with tools add one more point where reasoning can happen. Claude can think after each tool result, a behavior named interleaved thinking.